**Q: Should I have Claude start writing our nonprofit's AI policy right away, or look at what peers do first?**

Look at peers first. The example prompt in Claude Academy's "Generate an AI policy" use case gives its first instruction to Research, the Claude feature it uses for gathering outside examples. The wording is: "First, use Research to find examples of AI policies from other nonprofits, particularly those serving vulnerable populations or working with youth." The stated purpose is to learn two things: what governance frameworks are emerging across the sector, and what specific protections other organizations are putting in place. The example comes from a youth mental health nonprofit, which is why it singles out those groups. The request for the policy itself follows in the same prompt.